**Q: My understanding is that a memory store can't be added to a Claude Managed Agents session once it's running. Is that correct?**

That's correct. A memory store, which is a collection of text documents that persists across sessions, can be attached only at session creation. You list it in the session's `resources[]` array with `type`, `memory_store_id`, `access` and `instructions`:

```json
{
  "type": "memory_store",
  "memory_store_id": "memstore_…",
  "access": "read_only",
  "instructions": "…"
}
```

The `access` field takes `read_write` or `read_only`, and `read_write` is the default. The `instructions` text is limited to 4096 characters.